Your Anthropic account team handles requests for access to self-hosted Claude Managed Agents, in which your own server starts the agent sessions. Contact them if your organization doesn't have access yet. Members of a Claude Console organization that already has access have a different route: they sign in to the Claude Console at https://platform.claude.com and switch to that organization.